**Continue verification** and **Retry verification** are the buttons for cloud accounts that aren't linked yet in Claude Platform's Verification Portal. Open the account from the **Linked accounts** page: the status **Waiting for verification** calls for **Continue verification**, and **Verification failed** calls for **Retry verification**. An attempt in either state is stored only in your own browser until verification succeeds, which is why other admins see that AWS account, Google Cloud project or Azure subscription as not linked.